When a general ledger (GL) line and its subledger counterpart disagree, someone has to trace the mismatch back to the entries that created it on both sides and explain what differs and why. Anthropic's Claude for Financial Services repository (`anthropics/financial-services`) gives that job to a skill that follows the audit trail from the break row to each originating entry. The skill is called break-trace. It ships in the GL Reconciler agent plugin, at `plugins/agent-plugins/gl-reconciler/skills/break-trace/SKILL.md`.